**Just switched to Ghostty. I remember having to edit my terminal config to get Shift+Enter working in Claude Code. Same routine again?**

Not for Ghostty. Claude Code 2.1.0, released January 7, 2026, changed Shift+Enter to work out of the box, without modifying terminal configs, in four terminals:

- iTerm2
- WezTerm
- Ghostty
- Kitty

Ghostty is on that list, so on 2.1.0 or later you can leave its config alone and try the key combination directly. The change named only those four terminals and made no promise about others. If Shift+Enter doesn't work in Ghostty, first run `claude --version` to see whether your installation predates 2.1.0.